In the Python test runner for a newsroom's Claude-powered headline suggester, any exception is caught and the case is written down with a score of zero so that the script keeps moving. The average now mixes poor headlines with requests that never got an answer.

An API failure during an eval case belongs in the results as an error status, with no zero grade standing in for it:

```
correct:    status: error
incorrect:  grade: 0
```

A zero grade reads as though the app produced a bad headline, when the Claude API call simply failed.

The developer doesn't wait for a real failure to learn how the runner behaves. Before the first paid full run, he triggers an API error on purpose, opens the row that the runner wrote, and confirms that it shows `status: error`.